An MCP tunnel is a Claude Platform feature that gives Claude a route to a private MCP server. Claude can call the server through the tunnel even though nothing on the developer's side listens on a public port. The feature is in research preview, so a developer has to request access at https://claude.com/form/mcp-tunnels before trying it. Claude Enterprise has its own documentation for MCP tunnels, separate from the Claude Platform material.